**Our OAuth server doesn't always report an expiry. How should my token closure for the Rust Claude client handle both cases?**

Match on the optional lifetime. In the Anthropic Rust SDK (beta), the closure you give to `credentials()` wraps the token in `AccessToken`, imported from `anthropic::credentials`, and attaches a lifetime only when one came back:

```rust
.credentials(async move || {
    let request = oauth.exchange_client_credentials();
    let token = request.request_async(&http).await?;
    let access_token = AccessToken::new(token.access_token().secret());
    anyhow::Ok(match token.expires_in() {
        Some(lifetime) => access_token.expires_in(lifetime),
        None => access_token,
    })
})
```

Here `oauth` is a client from the `oauth2` crate and `http` is the `reqwest` client that sends the token request. The `Some` arm calls `expires_in(lifetime)`, the `None` arm returns the token unchanged, and `anyhow::Ok` wraps either one.